**Once I've turned on usage credits in Claude, what triggers them, and when do they stop?**

On a paid Claude plan (Pro, Max, or Ultra), the trigger is fully using any one of your included limits. That can be a five-hour session limit if your plan has one, the weekly limit, or, on Max and Ultra, the separate weekly limit for Fable. At that point your requests move to pay-as-you-go pricing on usage credits and keep working. Two things end it: reaching the monthly spend limit you set, or running your credit balance out while auto-reload is off. Auto-reload is the setting that buys more credits when your balance falls below a threshold you choose.